The eval runner for a parking-dispute letter drafter pulls in several npm packages with floating versions. Its developer has just allowed that runner command for the session so that `/claude-api hillclimb`, the loop that improves a Claude-powered app against a fixed eval, can run rounds unattended. He asks what exactly protects his machine during those rounds.

The security boundary of the loop is that session allowlist entry. Anything the allowed command executes runs under his standing approval, and that includes the runner's dependencies. They should therefore stay pinned: keep a lockfile and install with

```
npm ci
```

The entry itself should name only the one runner command. The scaffold's harness-integrity gate, which hashes the runner and certain files to spot edits, doesn't replace pinning, since it does not cover `node_modules/` or interpreter and SDK versions.